An operations lead at a payments startup wants to combine outgoing fee entries from one wallet into summaries, but she worries that incoming deposits or other tokens will be swept in too.

In TRES Finance, a rollup rule consolidates repetitive sub-transactions into one entry per interval, and it is keyed on four dimensions that together define exactly which sub-transactions it claims: internalAccount (the wallet), asset key, platform, and balanceFactor (the direction, where `-1` is outflow and `1` is inflow). A rule for outflows of one asset key from one wallet therefore leaves inflows and other assets alone.

Optional discriminating filters narrow a rule further: fees, methodIds, subtxType, amount bounds and counterparties. The `tres-rollup-rules` skill in the TRES Finance plugin for Claude Code requires everything that Claude proposes to map onto this shape.